Uploading footage comes first, directing cuts, captions, reframing and motion graphics in chat comes next, and refining or exporting the video in a preview comes last. This sequence is how the Claude marketplace listing describes working with AI Producer by OpusClip, and the preview used in the final step is called the AI Producer preview.